Two symptoms in a Claude Managed Agents session (beta) can share a cause. In one, the session is created but the private GitHub repository then fails to clone. In the other, a public repository clones and accepts the agent's local commits, yet `git push` fails. Both happen when the mounted `github_repository` resource has no GitHub token, which is supplied through its `authorization_token` field.